**Q: Since I dropped my bash tool session to an unprivileged user, some commands Claude requests get refused by the OS. What do I send back?**

Pass along what the shell said and flag the call as failed. In the Claude API's bash tool (`bash_20250124`), where your application runs the commands, a permission problem is reported as a `tool_result` block in a `user` message. The shell's message goes in `content`, and `"is_error": true` marks the failure:

```json
{
  "role": "user",
  "content": [
    {
      "type": "tool_result",
      "tool_use_id": "toolu_01A09q90qw90lq917835lq9",
      "content": "bash: /root/sensitive-file: Permission denied",
      "is_error": true
    }
  ]
}
```

Leave the account restricted, since the session is meant to run as the least-privileged user that can do the work.